Auditing his Slack setup, an IT administrator named Felix opens a marketing channel's settings and reads that it uses the company-wide fallback. Yet Claude in that channel runs a tool the fallback never installed.

The label is the source of the confusion. In Claude Tag, any scope (a channel, a workspace, or the whole organization) with no environment chosen shows **Organization default** in its **Environment** picker. That label doesn't prove sessions run on the organization's default environment. They may run on an environment chosen in a channel rule that matches the channel's name, on the workspace, or on the **Slack** page, because Claude checks all of those before falling back to the default.

Felix can find the real one by looking at matching channel rules and at the workspace and **Slack** pages under **Claude's access > Channels**, where each page's **Advanced** tab holds the picker.